**We've always passed `budget_tokens` for thinking. After switching models our requests come back 400. Did the parameter go away?**

On many models it did. `budget_tokens`, the Claude API parameter that set a fixed token allowance for extended thinking, is removed on Fable / Mythos 5/5.1/5.2, Opus 4.7+ and Sonnet 5+. Sending it to any of those returns a 400 error, which matches what you see. Opus 4.6 and Sonnet 4.6 are one step behind: there `budget_tokens` is deprecated rather than removed.

For all of these models, drop the budget and use adaptive thinking instead. In the Python SDK, that means passing `thinking={"type": "adaptive"}` to `client.messages.create()`.